**Can the self-hosted Agent Proxy put Google Cloud tokens on my Claude Code sessions' requests by itself? I'd like not to store a token anywhere.**

It can. In an entry of the proxy's secrets file, replace the `material` field with `identity: gcp_access_token` or `identity: gcp_id_token`. The self-hosted Agent Proxy then creates a token as its own Google Cloud identity and attaches it to requests going to that entry's hosts.

```yaml
gcp-id:
  identity: gcp_id_token
  allowed_hosts: [example.com]
```

The file may hold at most one `gcp_access_token` entry and one `gcp_id_token` entry. By default, sessions can make the calls the identity is permitted to make on the listed hosts, including writes and secret reads, so limit its roles before adding the entry.